**RBAC groups have `create` and `delete`, so I assumed roles do too. How do I create an RBAC role with the Anthropic Python SDK?**

The SDK has no method for that. For RBAC (role-based access control) roles, `client.organization.rbac_roles` exposes read methods only:

```python
roles = client.organization.rbac_roles.list()
role = client.organization.rbac_roles.retrieve(rbac_role_id)
permissions = client.organization.rbac_roles.permissions.list(rbac_role_id)
```

`list(**params)` calls GET /v1/organizations/rbac_roles and returns `SyncPageCursor[RBACRole]`. `retrieve(rbac_role_id)` calls GET /v1/organizations/rbac_roles/{rbac_role_id} and returns an `RBACRole`. To inspect a role's permissions, `permissions.list(rbac_role_id, **params)` calls GET /v1/organizations/rbac_roles/{rbac_role_id}/permissions and returns `SyncPageCursor[RBACRolePermission]`. The two list methods give cursor-paginated results.